Where do your company's own Claude requests go once eligible and ineligible customers ("end customers") have separate homes for zero data retention (ZDR) purposes? They go in a third workspace, account, project, or subscription, depending on the platform. One case calls for a separate organization instead, which spares you a second traffic move. Talk through that organization's setup with your Anthropic account team before you create it, since Legacy ZDR might be missing from a new one. The case in question is planning to adopt Enterprise Frontier Safeguards.